**A loop's timer and its container in Claude Code cloud sessions**

In a Claude Code cloud session, a timer does not outlast the container it belongs to: when the container stops, the timer stops. Starting with version 2.1.319, Claude Code points this out and offers a loop that survives. Both the notice and the offer appear in the confirmation for the `/loop` command.